Sender Profiles in Sent are profiles that belong to an organization. According to its Claude marketplace listing, the Sent connector for Claude can create, list, view, update and delete them, and it can check channel readiness for each profile. Required documents are submitted in the Sent dashboard. The tool list on the listing includes `sender_profiles.list` and `sender_profiles.get`.